**Q: I want Claude to see how long a task has been running. My plan is to update the time in the system prompt on each request. Good approach?**

Choose a different placement, because the clock should never be delivered by rewriting `system`. Append the elapsed time as a new message that comes after the newest user message. Where the Claude model you use accepts a mid-conversation system message, meaning a system message placed within the conversation, use one for the clock.

Showing elapsed time goes together with telling the model that time matters, and it is useful when wall-clock time is a concern. Anthropic's published runs finished sooner and cost less per task this way, with a small score cost, so test it on your eval.